# Compatibility sheet for workload authorization grants

Workload authorization grants (WAG) let a Claude Managed Agents agent call an OAuth-protected MCP server as itself, using a vault credential of type `wag`. This sheet lists what the feature works with and what it excludes.

**Platform and status.** WAG runs on the Claude API, in beta, under the header value `managed-agents-2026-04-01`. An organization must request access through claude.com/form/workload-authorization-grants.

**Zero data retention (ZDR).** WAG is not eligible, apart from self-hosted Managed Agents under Legacy ZDR. Because sessions are stateful resources, their transcripts remain until you delete them.

**Models.**

| Family | Supported model IDs |
|---|---|
| Fable | `claude-fable-5`, `claude-fable-5-1`, `claude-fable-5-2` |
| Mythos | `claude-mythos-preview`, `claude-mythos-5`, `claude-mythos-5-1`, `claude-mythos-5-2` |
| Opus | `claude-opus-4-5-20251101`, `claude-opus-4-6`, `claude-opus-4-7`, `claude-opus-4-8`, `claude-opus-5`, `claude-opus-5-5`, `claude-opus-5-6` |
| Sonnet | `claude-sonnet-4-6`, `claude-sonnet-5`, `claude-sonnet-5-5`, `claude-sonnet-5-6` |
| Haiku | `claude-haiku-4-5-20251001`, `claude-haiku-5-5` |

**MCP servers.** Only servers that support WAG can be used, so confirm support in the server's documentation. A server you operate yourself has to accept workload authorization grants. The agent must declare the server, and the credential's `mcp_server_url` is the server's `https` URL as the agent declares it.

**Ways to authenticate during setup.**

| Method | Supported |
|---|---|
| CLI sign-in | Yes |
| Workload Identity Federation | Yes |
| Developer API key | Yes |
| Admin API key | No |

**Roles.** Setup requires permission to create vaults and credentials in the workspace where your agents run. In the Default Workspace, the `developer` organization role holds it. In any other workspace, the Workspace Developer role does.